**Decision guide: which Zoom Whiteboard API download do you need?**

The Whiteboard reference in the Zoom plugin, a partner-built Claude plugin in Anthropic's knowledge-work-plugins repository, lists 32 Zoom Whiteboard API operations on 21 path templates under the base URL `https://api.zoom.us/v2`. It groups them by 8 tags. Three operations are summarized as downloads, and each sits under a different tag.

**Do you want an export of whiteboards?** Use the Export tag, which has 3 task-based operations. `POST /whiteboards/export` creates the export, `GET /whiteboards/export/task/{taskId}/status` reports its generation status, and `GET /whiteboards/export/task/{taskId}` downloads it.

**Do you want an imported whiteboard file?** Use `GET /whiteboards/{whiteboardId}/files/{fileId}`, one of 2 operations under the File tag. The other, `POST /whiteboards/files`, uploads a file for whiteboard import. The related Import tag also has 2 operations: `POST /whiteboards/import` creates a new whiteboard by import, and `GET /whiteboards/import/{taskId}/status` gets the import status.

**Do you want session activity?** Use the Archiving tag, which has 3 operations. `GET /whiteboards/sessions` lists whiteboard sessions. `GET /whiteboards/sessions/{seesionId}` lists a session's activities, and the reference spells that parameter `seesionId`. `GET /whiteboards/sessions/activity/download/{path}` downloads a whiteboards activity file.

The path parameters distinguish the three downloads:

| Download | Path parameters | Tag |
|---|---|---|
| Whiteboard export | `taskId` | Export |
| Imported whiteboard file | `whiteboardId`, `fileId` | File |
| Activity file | `path` | Archiving |

Needs outside these four tags fall under the remaining four: Collaborator with 4 operations, Document with 5, Project with 12 and Settings with 1.